Private and public universities share two adjustments in the Enterprise Frontier Safeguards (beta) application that Anthropic runs through its Verification Portal: both supply an accreditation ID, and both can skip the registration number. A public university differs in two further ways. It also provides a government web page that names it, and it can leave out the finance figure and the majority owner. Those two omissions aren't offered to a private university.